A crash on session leave in an app built with the Zoom Video SDK for Windows can come from screen shares that were never unsubscribed, according to the screen share guide in the Zoom plugin. Preventing it means keeping a record of subscribed shares, here a map keyed by the share action, and walking through that record when the session ends. Each tracked share is released before cleanup by calling `unSubscribeWithView` on its canvas.

```cpp
std::map<IZoomVideoSDKShareAction*, bool> subscribedShares_;

// On session leave - cleanup all
for (auto& pair : subscribedShares_) {
    // Unsubscribe each
}
```